A machine with no maintenance records would fall to the bottom of a downtime ranking and look reliable, when really it is just unreported. To prevent that false impression, Claude is instructed to put unreported assets in a separate list and state that they lack history, in line with the shared file `absent-is-not-zero.md`. The instruction is part of bad actor mode, the asset-ranking batch mode of the breakdown-diagnosis skill in the Claude for Manufacturing plugin.